Granting someone early access to a Linked billing app, a beta feature of Claude Platform OAuth, happens in the Claude Console. Start at https://platform.claude.com/customers/oauth-apps and open the app, then switch to its **Settings** tab. Below **Who can link**, type each person's Claude account email and press **Add** after every one. Finish by pressing **Save changes**. The people entered this way make up the app's **Test users** list.